An average gap between requests can hide a mix of rapid turns and long pauses, so it is the wrong basis for deciding how long a Claude API prompt cache should live. Look at how the gaps are distributed instead, timing each from one request's start to the following request's start. Measuring only the idle time after a response would understate the gap, since generation time also uses up the cache's lifetime. That distribution decides the TTL: default or 1-hour.